**How does a plain-English request like "find last quarter's invoices" actually reach our database when we use the Claude API?**

Through tool use, which is the bridge between natural-language requests and the existing systems that fulfill them: databases, internal APIs and filesystems. You describe an invoice lookup as a tool with a schema for its inputs. Claude reads the user's request, chooses that tool, and returns a `tool_use` block holding the tool name and JSON arguments. Your application takes the arguments, queries the database, and sends the output back in a `tool_result` block. Claude never receives your implementation; it gets only the schema and the result you return. An internal API or a file store connects the same way.